**Questions a new teammate might ask about Claude Sonnet 5.6**

*Can I see the instructions this model runs under when I chat with it on claude.ai?*

Yes. A system prompt is the set of standing instructions given to a model ahead of a conversation, and Anthropic makes public the one that Claude Sonnet 5.6 uses on claude.ai and in the Claude apps. It appears among the system prompts release notes: https://platform.claude.com/docs/en/release-notes/system-prompts/claude-sonnet-5-6.

*Is that the same thing as the system card?*

No, although the names are similar. The system card is a report on the model's safety evaluations and on the decisions made about deploying it. For Claude Sonnet 5.6, read it at https://www.anthropic.com/document/claude-opus-5-6-sonnet-5-6-system-card. The address includes "opus-5-6" as well, and it is the right link for Sonnet 5.6.

*My script needs to know what `claude-sonnet-5-6` supports. Should it parse one of those pages?*

Neither page serves that purpose. Use the Models API, which is how code queries a model's limits and capabilities. Its documentation lives at https://platform.claude.com/docs/en/api/models/list.

*What are the headline numbers if I only need them for a planning conversation?*

Claude Sonnet 5.6 was released on December 21, 2026. It has a context window of 1M tokens and a maximum output of 128K tokens, accepts text and images, and produces text. Its base price is $2 per million input tokens and $10 per million output tokens.

*How do I keep the three resources straight?*

Match each to its subject. The system prompt page shows what the model is told on claude.ai and the Claude apps, the system card records how its safety was evaluated, and the Models API answers programmatic questions about limits and capabilities.